Where does the figure of 108,000 input tokens for a 300,000-character sublease come from? It is extrapolated from a measured request. Anthropic's example summarization prompt, run on a sample sublease agreement, consumed around 105,000 input tokens, which corresponds to roughly one token for every 2.8 characters. Carrying that ratio over to 300,000 characters yields the number in Anthropic's cost estimate. The measurement held on both models in the comparison, Claude Opus 5.5 and Claude Haiku 5.5.